Dispatchers at a moving company sometimes ask which assistant run produced a particular quote. The developer answers from a spreadsheet that pairs opaque run IDs with job numbers, and it is often out of date.

Claude Managed Agents lets the session itself carry those labels. Session creation accepts an optional `title`, a human-readable string such as `"Hello World Session"` that appears in logs and dashboards. It also accepts an optional `metadata` object of user-provided key-value pairs, with a maximum of 8 keys. In TypeScript:

```ts
const session = await client.beta.sessions.create({
  agent: agent.id,
  environment_id: environmentId,
  title: "Quote for three-bedroom move",
  metadata: { job: "J-2210", depot: "north" },
});
```

Both fields are returned on the session object, and both can be changed later through a session update. The `agent` and `environment_id` fields remain the only required ones.